Specificity, in a classification eval of a Claude app, is reported on the negative cases: it is the share of true negatives that the app correctly left unflagged. Its counterparts on the positive cases are precision (how many of the app's flags were right) and recall (how many true positives the app caught). The false-positive rate and overall accuracy are reported beside these three. All five stay separate metrics and are not merged into one figure.